A cloud architect at a media company keeps buckets with more than one cloud vendor. A request involving one of them is turned down, and she wants to tell whether the trouble is the vendor or the region.

The error code separates the two. In the Claude API's beta External Storage endpoints, which handle buckets in an organization's own cloud account, `provider_not_allowed` (HTTP 400) means the request can't use External Storage on this cloud provider. The error's message says why, so that text is the thing to read. The details object, `BetaProviderNotAllowedErrorDetails`, contains just the code:

```json
{"error_code": "provider_not_allowed"}
```

A region problem has a different code. `unsupported_region`, also HTTP 400, means `provider_config.region` is not a region where External Storage is available.